**My hill-climb summary says "v3 wins with the top score." A reviewer called that too thin. What's missing?**

The reason is missing. When you iterate on a Claude app against a fixed eval with `/claude-api hillclimb`, the paragraph in `narrative.md` names the variant that currently leads and explains why in terms of the changes that were made. The status table above the paragraph already shows the scores, so repeating them adds little.

Here is the intended style: "v4 has the best recall, but v3's prompt tightening traded a little recall for precision and nets the higher overall score". That sentence names a specific change (prompt tightening), its effect (some recall given up for precision) and the outcome (a higher overall score). Keep yours to one short paragraph and tie the result to your own edits in the same way.